A Zoom App whose user chooses options in the main client, such as a theme or language, can bring them into a meeting through a request and a reply. Once the other side connects, the meeting instance sends `request-settings`. The main client instance's `onMessage` listener returns a `settings` message, which the meeting instance applies. The Zoom plugin's zoom-apps-sdk skill calls this pattern "Pre-Meeting Settings". The meeting side reads:

```javascript
let settings = null;

zoomSdk.addEventListener('onMessage', (event) => {
  const msg = JSON.parse(event.payload);
  if (msg.type === 'settings') {
    settings = msg.data;
    applySettings(settings);
  }
});

zoomSdk.addEventListener('onConnect', async () => {
  await zoomSdk.postMessage({
    payload: JSON.stringify({ type: 'request-settings' })
  });
});
```